**Account lookup in Common Room's account-research skill**

Step 2 of the Common Room plugin's `account-research` skill has Claude find the account's Organization record by domain (`companyWebsite`) or by name (`companyName`). The search covers the whole workspace rather than only My Segments, the user's own segments, and Claude is told to say so when the account is not in My Segments. An exact match is tried first. If it returns nothing, Claude tries a partial match and confirms it with the user before proceeding.